**Getting untrusted text in front of Claude as tool output**

A file that others can edit has just been loaded or modified, and the user wouldn't expect Claude to trust it, yet Claude needs its contents. One option is to ask Claude to read it with a tool, without quoting any of it. The other doesn't wait for Claude to act. Once the next user message is in place, the application adds two messages: an `assistant` one with a `tool_use` block, then a `user` one with the text inside a `tool_result` block. That second technique is writing the tool call yourself in the Claude API.